**I'm new to administering Claude Desktop. I assumed the Anthropic-managed Google Cloud option would have its own separate setting, not the one used for the AWS option. Is that right?**

No, the two options share one setting. In Claude Desktop on third-party (3P), where model inference goes through a provider your organization configures, the choice is made with `inferenceProvider`. Setting `inferenceProvider` to `anthropicGoogleCloud` selects the provider named Claude Models on Google Cloud (Anthropic managed). Giving that same setting the value `anthropicAws` selects Claude Platform on AWS. Anthropic's changelog announced both providers on December 10, 2026, and the Google Cloud option, like the AWS one, is available starting in Claude Desktop version 19.9903.0.